**I wrote a test asserting that the pre-send count from Claude's `count_tokens` equals the input tokens used by the real message. Is that a safe assertion?**

It isn't guaranteed to pass. The number that the Claude API's token counting endpoint (`messages/count_tokens`) returns in `input_tokens` is an estimate. In some cases, the input tokens actually used when the message is created differ from it by a small amount.

Loosen the test so that it doesn't depend on exact equality. The estimate remains suited to its purposes, which are managing rate limits and costs ahead of time, deciding which Claude model to route to, and fitting a prompt to a target length.